A table that ranks changes to a Claude API application by speed alone hides what they cost, and one ranked by spend alone hides the wait. For a project that cares about both, the claude-api skill has every table show the two side by side, one column for latency and one for cost. The columns match the skill's pair of sibling workflows. Shortening the wait per completed task is handled by `latency-optimize`, while reducing spend is handled by `cost-optimize`.